Nadia builds developer tooling at a logistics firm and had two wishes for Claude Code. Her check that runs before a tool is used needed a way to pass extra information to the model. Separately, a skill she wrote needed to know which session it was running in.

Both arrived in Claude Code 2.1.9. That release added support for `PreToolUse` hooks to return `additionalContext` to the model, which gave Nadia's hook a channel for its extra information. It also added a string substitution that lets skills access the current session ID:

```
${CLAUDE_SESSION_ID}
```

Nadia could put that string in her skill wherever the session ID was wanted. The two additions apply to different things: `additionalContext` is returned by `PreToolUse` hooks, and `${CLAUDE_SESSION_ID}` is for skills.